**I'm new to this. When my company's identity provider handles sign-in, what does the MCP Inspector actually do to get a token for the MCP server?**

That mode is called enterprise-managed authorization, and you turn it on per server with `oauth.enterpriseManaged`. Two parties are involved: the enterprise identity provider (IdP) configured in the Inspector's Client Settings, and the resource authorization server, which issues the token for the MCP server. The Inspector takes three steps:

1. It signs you in at the enterprise IdP.
2. It exchanges that sign-in for a grant called an ID-JAG. The ID-JAG's audience is the issuer that the resource authorization server advertises.
3. It redeems the ID-JAG at the resource authorization server.

The IdP is an install-level client setting, while the enterprise-managed flag belongs to each server's `oauth` block in the catalog file.